Questions about demand, supply and inventory can be put to Claude so that the answers come only from TrueGradient data that is final and approved. The Claude plugin marketplace carries a plugin described as doing this through a set of five skills, which range from looking up a forecast to analyzing stock position. That plugin is named TrueGradient Planning Analysis.